`/synthesize-research` and `/roadmap-update` are two skills included in the Product Management plugin for Claude Cowork. The first, `/synthesize-research`, synthesizes user research drawn from interviews, surveys and feedback into structured insights. The second, `/roadmap-update`, works on the product roadmap: it can update an existing roadmap, create one, or reprioritize it.